**Q: A number turned up when I searched for available ones on Telnyx, and I can't tell if it's mine. Which Telnyx AI skill?**

Use `telnyx-numbers`. Within the Telnyx AI plugin from the Claude marketplace, this skill is an offline Telnyx diagnostic whose subject is number availability and account ownership. The question it is built around matches yours closely: "Does a phone number in an availability search belong to my account?" Numbers are one of the four areas that the Telnyx AI plugin troubleshoots with its ten offline guides, alongside messaging, voice events and AI Assistants.